A plant's tooling developer is reading through a plugin folder and wants to know which supporting document governs each stage of a design comparison, so she can find the weighting guidance quickly.

The trade-study-report skill in Anthropic's Claude for Manufacturing plugin loads four files:

- `reference/matrix-and-scoring.md` for Steps 1 to 3: validating the matrix, citing scores, normalization and criterion direction.
- `../../shared/contracts/variant-manifest.md` at Step 2, to read scores from a generated or hand-authored manifest.
- `reference/sensitivity-analysis.md` for Step 4, always, before ranking is presented as final.
- `reference/decision-memo.md` for Steps 5 to 7: constraint compliance, the memo and the comparison table.

For varying the weights, she wants the sensitivity file. Step 4 is never optional, because weights are subjective and the check shows where the winner flips.